**EFS won't turn on for my workspace, and the Compliance API is off**

*I tried to enable Enterprise Frontier Safeguards on a workspace for one of our customers and Anthropic refused the change. We haven't switched on the Compliance API yet. I assumed that could wait until afterwards. Is it related?*

Yes, and the order needs to be reversed. While the Compliance API is off, Anthropic refuses two workspace changes: turning on Enterprise Frontier Safeguards (EFS) and turning off Anthropic Human Review. Either one is blocked for the same reason.

Turn on the Compliance API first, then make the workspace change again. If you plan both to enable EFS and to switch off Human Review when offering EFS to your customers, treat the Compliance API as a prerequisite for the two of them.